A brewery's stock agent strips every thinking block before each request. That includes the moment when Claude has just asked for the hop inventory through a tool and the app is returning the numbers. The reasoning that led to the lookup is gone before Claude sees the result.

Leaving out thinking is allowed on Claude models with preserved thinking, such as Claude Opus 5.6, as long as it is the oldest blocks, the newest, or all of them, with no gap in between. Claude loses whatever is omitted. An open tool call deserves different handling: while a `tool_use` is being answered, send that turn's thinking back to the Claude API so that Claude finishes the round with its reasoning.

The agent can drop thinking from older, finished turns and return the current assistant turn whole, even when its thinking text is empty, followed by the `tool_result`.